**Server-side fallback on a message thread**

Server-side fallback (beta) retries a refused Claude API request on the models given by the `fallbacks` field. On a message thread it doesn't promise an attempt on each of them, because the API might skip a fallback model there. Code that uses threads should check what ran. A `fallback_message` entry in `usage.iterations` signals that a fallback model ran, and the top-level `model` names the model that produced the message.